"Keep the prompt lean" is one of four principles that the skill-creator skill (in Anthropic's claude-plugins-official repository) gives Claude for revising a skill. It says to remove things that aren't pulling their weight. It also says to read the transcripts of the test runs, not just the final outputs. If the skill appears to be making the model waste time on unproductive work, Claude can try deleting the parts responsible and see what happens.